**Q: Years of Snowflake here, moving to Databricks. `DATEDIFF` takes the start date first there too, right?**

No. In the Databricks SQL reference of the `sql-queries` skill in Anthropic's data plugin, the end date comes first and there is no unit argument: `DATEDIFF(end_date, start_date)`. The same skill writes the Snowflake version as `DATEDIFF(day, start_date, end_date)`, so both the order and the argument count change when you translate. For the rest of basic date work in Databricks, the skill lists `DATE_ADD` and `ADD_MONTHS` for arithmetic, and `CURRENT_DATE()` and `CURRENT_TIMESTAMP()` for the current date and time.

```sql
-- Current date/time
CURRENT_DATE(), CURRENT_TIMESTAMP()

-- Date arithmetic
DATE_ADD(date_column, 7)
DATEDIFF(end_date, start_date)
ADD_MONTHS(date_column, 1)
```